Exporting files by hand can be designed out of a nonprofit workflow if Claude can reach the underlying systems itself. When a process depends on data in Google Drive, coordination over Gmail, or dates in Google Calendar, the user links those services in Claude.ai first and starts solution design afterward. The links are called MCP connections, and the options for nonprofit tools can be browsed in the MCP directory.